A contractor is about to paste a prompt into Claude Code and notices bracketed text in it. He wants to know what he has to fill in so that the instructions fit his client's project.

The prompt is `prompts/01-dependency-map.md` from the Claude Code Migration Kit, which builds the file that orders all the migration work. It has three placeholders. `[your dependency mechanism]` is what the mapping script parses, such as imports, include directives or build files. `[crate / package / module]` names the target language's boundary, the level to which the file graph is condensed for a second cycle check. `[reviewer model]` is the model that runs the two reviewers who verify the map. The contractor doesn't pick that last value on the spot, because it comes from the Model plan signed off at the feasibility gate.